Priya runs the books for a small bakery and has a Claude Pro subscription. One afternoon she asks Claude for three Excel budget workbooks and a PowerPoint deck, and she notices her allowance shrinking faster than on days when she only asks questions. She wonders whether the files are counted against some separate meter.

They aren't. Claude's code execution and file creation capability, which builds spreadsheets, presentations, Word documents and PDFs by writing and running code in a sandboxed environment, draws on the same usage limits as the rest of her plan. The difference is the rate: producing files consumes more of that limit than an ordinary chat does. This applies on every plan that has the capability, namely Free, Pro, Max, Ultra, Team and Enterprise. Priya should expect a day heavy on generated files to use up her limit sooner than a day of plain conversation.